Somatic variant calling in nf-core/sarek 3.7.1 can draw on GATK Mutect2, on Strelka2, or on a caller for structural variants. In the tool list kept by Anthropic's Bio-Research plugin, these are written `mutect2`, `strelka` and `manta` respectively, and they are passed to the `--tools` parameter. Of the three, the one that appears under both the germline heading (as Strelka2 germline) and the somatic heading (as Strelka2 somatic) is `strelka`.